Subscriber API credits are a monthly benefit of Claude Max, Ultra, and Team plans, with discounted Team plans counted among them. They pay for use of the Claude API, which lets a subscriber build and run their own applications and agents. Claiming them means linking a Claude Console organization to the plan, and the credits then land in that organization each billing cycle, or monthly on an annual plan. Claude Platform doesn't ask for a payment method. The credits aren't available on any cloud platform.